To offer a plugin from the GitHub repository `acme-corp/code-formatter` in Claude Code without hosting a marketplace repository, list it in a `plugins` array inside `settings.json`. Each array item has its own `name` and `source` object. The array belongs to a marketplace of type `settings`, registered below as `team-tools` under `extraKnownMarketplaces`; turning the plugin on takes a separate `enabledPlugins` entry.

```json
{
  "extraKnownMarketplaces": {
    "team-tools": {
      "source": {
        "source": "settings",
        "name": "team-tools",
        "plugins": [
          {
            "name": "code-formatter",
            "source": {
              "source": "github",
              "repo": "acme-corp/code-formatter"
            }
          }
        ]
      }
    }
  }
}
```